Tool schemas, the descriptions that tell Claude what each tool does, must be included again when tool results go back to Claude on Amazon Bedrock. The conversation history at that point refers to tools by name. Without the schemas, Claude would be confused by those references and would not understand what a tool like `get_current_datetime` actually does. The Claude Academy Bedrock course therefore passes the schema in the follow-up call of its Python `chat` helper:

```python
text, parts = chat(messages, tools=[get_current_datetime_schema])
```